**My strict parser rejects some report rows**

*I typed `model` and `product` as required strings for Claude Enterprise Analytics API cost and usage reports. Validation now fails on nulls. Malformed responses?*

They're valid, so loosen the types. Grouping by `model` yields `model: null` for usage or cost that isn't attributed to a model, such as code execution and some flat fees, and those rows can carry `context_window: null` as well. Grouping by `product` yields `product: null` when no known product is attributed. One more case needs handling: before November 1, 2026 (UTC), some rows without a model say `model: "no-model"` instead. The two values should be treated the same, so normalize them on load. In Python:

```python
model = row["model"]
if model == "no-model":
    model = None
```